Someone adding a custom connector in Claude needs two pieces of information when the remote MCP server expects an API key or bearer token: which header name to use and where the key comes from. Supplying both is the server developer's job, and they should be documented for the people who add the connector. This duty comes with choosing static credentials in request headers, the `static_headers` authentication type.